Compatibility with existing systems was the reason that the Model Context Protocol (MCP) design for the OAuth client credentials flow kept a second option beside its recommended one. RFC 7523 JWT Assertions held the recommended position, yet a machine-to-machine client could also authenticate with a client secret sent through HTTP Basic authentication. That allowance appears in SEP-1046, created on 2025-07-23. The proposal has reached Final status and does not reflect changes made to the protocol afterward, which the current MCP specification covers.